The internal dashboard at a field-service company turns a client's row green as soon as an ID comes back from Anthropic. The company gives elevator-repair contractors a Claude assistant through Amazon Bedrock, and staff treat green as the signal to continue setup.

An ID alone is too early a signal. In Enterprise Frontier Safeguards (EFS) onboarding, a newly created user profile (the record that identifies an end customer to Anthropic) must be approved by Anthropic before the platform goes on. Approval is checked by retrieving the profile, shown here in the Anthropic Python SDK with the stored `uprof_` ID:

```python
import anthropic

client = anthropic.Anthropic()

profile_id = "uprof_011CZkZCu8hGbp5mYRQgUmz9"
profile = client.user_profiles.retrieve(profile_id)

print(profile.programs)
```

The row should turn green only when `programs.efs.status` is `active`. A dashboard written in C# or Go reads the same field as `Programs.Efs.Status`.